A museum's exhibit-planning system has one agent directing three others: a label writer, a loan tracker and a floor-plan helper. Only the loan tracker changed, and the developer wants the lead agent to adopt that change while the other two stay exactly as they are.

The lead agent is a coordinator in Claude Managed Agents on Amazon Bedrock, a beta service, and two rules govern updating it. First, an update replaces the agent list, so the request sends all three agents rather than only the loan tracker. Second, an entry with no version moves to that agent's latest version. The label writer and floor-plan entries therefore keep their current `version` values (`Version` in C# and Go), and only the loan tracker's entry names a new one. Dropping the version from the label writer's entry would move it to its latest version along the way.